# Worked example: AWS credentials for Claude Code on Bedrock in PowerShell

Priya uses PowerShell and wants Claude Code to reach Claude through Amazon Bedrock. Claude Code takes credentials from the default AWS SDK credential chain, so her task is to put credentials where that chain looks.

**First trial: temporary credentials.** She starts with temporary credentials and sets them for the current shell only:

```powershell
$env:AWS_ACCESS_KEY_ID = "your-access-key-id"
$env:AWS_SECRET_ACCESS_KEY = "your-secret-access-key"
$env:AWS_SESSION_TOKEN = "your-session-token"
```

The third line is there because the credentials are temporary. With a key belonging to an IAM user she would omit it. Bash and Zsh users set the same three names with `export`.

**An option she considers: a saved key.** If she had an IAM user's access key and wanted it on disk, she could run:

```powershell
aws configure
```

She would enter an access key ID, a secret access key and a default region. The AWS CLI writes the key to the `default` profile in `~/.aws/credentials`, and the chain reads it from there. She passes on this, because AWS warns against IAM user access keys when working with real data.

**Final setup: an SSO profile.** Her company accesses AWS through IAM Identity Center, and she already has an SSO profile named `dev-team`. In a new PowerShell window she signs in and then tells Claude Code which profile to use:

```powershell
aws sso login --profile=dev-team

$env:AWS_PROFILE = "dev-team"
```

A colleague on Zsh runs the same login command followed by `export AWS_PROFILE=dev-team`.